A pinned Anthropic SDK version is the safeguard for applications that call Claude models numbered 4.6 or lower on Amazon Bedrock's `bedrock-runtime` endpoint. An existing project stays on the SDK version it uses today, and a new install takes the last major version before API version `2026-10-21`. The pin goes where the SDK is installed, so that a later install cannot upgrade it. In Python, the install command carries an upper bound:

```bash
pip install -U "anthropic[bedrock]<2"
```